**Finding live state for compaction, hand-off or cleanup in MCP**

An agent orchestrator that performs compaction, hand-off or cleanup benefits from knowing which values in Model Context Protocol (MCP) tool results refer to live state. Under SEP-2567, created on 2026-03-11, an identifier like `basket_id` carries no marker, so its role is inferred from names and tool descriptions. The remedy that the SEP anticipates is a follow-up proposal for explicitly declared state handles, which would spare orchestrators from parsing those descriptions. SEP-2567 treats this as future work and does not define it.